A Claude Code session is a request that the API credits included with Claude Max, Ultra, and Team plans don't cover. Those credits pay for the Claude API, Claude Managed Agents, the Claude Agent SDK, and the playground in the Claude Console. If an organization holds only these included credits and someone runs a Claude Code session against it, Claude Code displays:

```text
Credit balance too low · Add funds: https://platform.claude.com/spending/billing
```

The address in the message is the Console's Billing page.